Giving your approval unlocks some actions in the Claude Duet research preview and not others. An email from one of your connected accounts can go out once you approve it. A securities trade, a transfer of money between accounts, or access to another person's account won't happen even if you say yes, and these are examples of off-limits actions, not the full list. Calling or texting other people is also something Claude Duet doesn't do.